**Q: Task A: fill out web forms. Task B: drive a desktop accounting app. Same Claude tool for both?**

Use a different tool for each. The browser use tool fits task A: it lets Claude navigate, read and interact with webpages in your own browser environment. The computer use tool fits task B: it gives Claude screenshot, mouse and keyboard control of a desktop environment.

For the plumbing, the Python and TypeScript SDKs include browser and computer use toolsets. These are classes that connect either tool to a browser or desktop. The environment itself comes from you, so plan on supplying the browser for the forms and the desktop where the accounting app runs.